A student hits odd behavior in Claude Code and wants to report it quickly. He opens the reporting command, tries to send it straight away with nothing typed, and finds that it won't go through.

The command is `/bug`, and Claude Code 2.1.178 (June 15, 2026) changed it in two ways. It began requiring a description before a report can be submitted, which is why his empty report stalls. It also stopped using model-refusal text as the title of the GitHub issue.

To file the report on 2.1.178 or later, he runs `/bug`, writes what went wrong, for instance the steps he took and what he expected, and then submits. Without a description, the report can't be sent.